**Q: 503 on a Claude Code managed settings configuration update. Did it go through? OK to resend?**

It may have gone through, and resending is safe. A write to `POST /v1/organizations/claude_code/managed_settings/configuration` that returns `503` may have been applied, so don't read the status as proof that the mode or the RBAC (role-based access control) Group order is unchanged. Retry the request.

This differs from the `request_body_timeout` error (HTTP 400) on the same endpoint, which means that the body didn't finish arriving in time and nothing was done. The endpoint is part of the Claude Code Managed Settings API, in beta for Claude Enterprise organizations only, so the retry needs the same `anthropic-beta: ce-claude-code-managed-settings-2026-10-06` header as the first attempt.